**Q: Before I trust my review agent on cron, I'd like to see it fail once. Is there an easy way to force an error with the Claude Agent SDK?**

Set a turn cap that the job cannot fit. The Claude Cookbook's scheduled repository reviewer (Python) runs a fresh, full review through its `run_review` helper with `max_turns=1`. The run ends with a terminal error result, and the SDK raises `ResultError` with subtype `error_max_turns` and terminal reason `max_turns`. The notebook's `except` block prints a failure line, and no completion line follows. The recorded run printed:

```
REVIEW-CYCLE-INCOMPLETE stage=induced subtype=error_max_turns reason=max_turns cost_usd=0.0032
```

The failed run still consumes cost, as the `cost_usd` field shows. If the review somehow completes under that cap, the notebook raises a `RuntimeError` instead.